Claude Tag's value compounds with tool and context access, Anthropic found while running the product internally. Each connected system makes every other one more useful, because Claude can combine context across them. Anthropic's illustration is Claude pulling a thread from Slack, a doc from Drive, a ticket from a tracker and a query from a warehouse into one answer that no single tool could provide.